Indication, past performance, and various study criteria are the factors used to put clinical trial sites in ranked order in the Medidata plugin for Claude. As the Claude marketplace listing describes it, the ranking serves Intelligent Trials customers who are matching sites to enrollment goals while planning a protocol. The tool in Medidata's MCP that weighs these factors is Predictive Site Ranking.